**A thread error in code that never set `thread`**

Seeing `thread_fingerprint_mismatch` can be confusing when nothing in your application asked for a message thread. With the Claude SDKs' beta client-side fallback middleware in place, the error appears after a refused continue request is retried on a different model inside a thread, and threads stay on one model. If you didn't add the thread yourself, check whether the calls come from the SDK's tool runner. It uses a thread by default, and disabling that thread is the fix.